**Design note: adopting Claude Opus 5.6 on Microsoft Foundry and Amazon Bedrock**

*Context.* Our service reaches Claude through two platforms. On Microsoft Foundry it uses an Azure-hosted deployment of Claude Sonnet 5.6. On Amazon Bedrock it calls the `bedrock-mantle` endpoint. We want Claude Opus 5.6 on both.

*Foundry.* We will create a Claude Opus 5.6 deployment and pass its name wherever a request expects the model ID. Since Foundry offers this model hosted on Anthropic only, leaving our Azure-hosted deployment alters where prompts are processed.

*Bedrock endpoint.* The ID `global.anthropic.claude-opus-5-6` is meant for `bedrock-runtime`, the endpoint with `InvokeModel` and `Converse`. We will check whether `bedrock-mantle` lists Claude Opus 5.6 as supported, and move to `bedrock-runtime` if it does not. Our service uses token counting, so support for that feature gets verified ahead of any move.

*Bedrock routing.* With the `global` prefix, AWS may route our requests worldwide. Confining them to one geography would take that geography's prefix. We will confirm which prefixes Claude Opus 5.6 accepts before switching, because a prefix that works for another model might not work here.

*Settings inherited from Sonnet 5.6.* Thinking and tool choice configuration needs no change, and the default effort is `medium` before and after. Two tasks remain: checking the data retention requirement of Claude Opus 5.6, and replacing every Sonnet model that we name as a fallback or as an advisor for the beta advisor tool.